**Comparing the Create, Get and Delete Tools in the Shortcut Plugin**

The Claude marketplace listing for the Shortcut plugin names 24 tools, and each name begins with one of three verbs. Nine begin with `create`, twelve with `get` and three with `delete`. The table arranges them by the object in each name.

| Object | Create | Get | Delete |
|---|---|---|---|
| Story | `create_story`, `create_story_checklist_item`, `create_story_comment`, `create_story_link` | `get_story`, `get_story_history` | |
| Epic | `create_epic`, `create_epic_comment` | `get_epic` | `delete_epic` |
| Iteration | `create_iteration` | `get_iteration`, `get_current_iterations`, `get_upcoming_iterations` | `delete_iteration` |
| Doc | `create_doc` | `get_doc` | |
| Label | `create_label` | | |
| File | | `get_file` | |
| Member | | `get_member` | |
| Objective | | `get_objective` | |
| Project | | `get_project` | |
| Team | | `get_team` | |
| Workspace token | | | `delete_workspace_token` |

Epics and iterations are the two objects that appear under all three verbs in the listing. Stories have the most creation tools, because checklist items, comments and links each have their own. Iterations have the most retrieval tools, with separate names for current iterations, upcoming iterations and a single iteration. Files, members, objectives, projects and teams appear in the listing only under `get`, while labels appear only under `create`. Deletion is the smallest group, made up of `delete_epic`, `delete_iteration` and `delete_workspace_token`.